**The 300000 ms floor on stream idle detection**

In the TypeScript Agent SDK, the shortest idle limit that Claude Code's stream watchdog accepts is 300000 milliseconds. The watchdog is the check that aborts a request once headers are in but the response body has stopped. A value such as `120000` is clamped up to the minimum, while higher values take effect. Both the default and the floor of `300000` belong to the `CLAUDE_STREAM_IDLE_TIMEOUT_MS` environment variable.